For a trade-show demo of a recipe-scaling kiosk, a developer needs a script that cuts the agent off at the same point on every run. A five-second timer fires too early on some runs and too late on others.

The Claude Managed Agents reference example `interrupt.ts` uses an event as its cue. It sends `user.interrupt` the moment it sees `span.model_request_start`, drains the stream to idle, then verifies via `sessions.retrieve()`. The demo's TypeScript loop can follow that order:

```ts
let sent = false
for await (const event of stream) {
  if (!sent && event.type === 'span.model_request_start') {
    sent = true
    await client.beta.sessions.events.send(session.id, {
      events: [{ type: 'user.interrupt' }],
    })
  }
  if (event.type === 'session.status_terminated') break
  if (event.type === 'session.status_idle' && event.stop_reason.type !== 'requires_action') break
}
```

The `sessions.retrieve()` check comes after the loop. Only the moment of sending is fixed, because the session still continues to a safe boundary before going idle.